Suppose a Claude Haiku 4.5 request sets `max_tokens` to 8,000, asks for a thinking budget of 8,000, and uses no interleaving between tool calls. It fails with a 400 error, because the budget has to be strictly smaller than `max_tokens`. Cutting the budget to 512 fails the same way, since 1,024 tokens is the smallest accepted amount. Both limits apply to `budget_tokens`, the budget field of the deprecated extended thinking setting (thinking type `"enabled"`) on Claude Platform.